The Zoom plugin, kept at `partner-built/zoom-plugin` in Anthropic's knowledge-work-plugins GitHub repository, is a Claude plugin for planning, building and debugging Zoom integrations. Its `meeting-sdk` skill includes an error-code reference for the Zoom Meeting SDK for Web. That reference sorts codes into six ranges:

| Range | Category |
|---|---|
| 0-2 | General/Success |
| 3000-3999 | Meeting Validation |
| 4000-4999 | Connection Status |
| 6000+ | System/Service |
| 10000+ | SDK Version |
| 13000+ | Simulive |